`ApiEnum<string, Effort>` is the type involved when an effort level is set in the Claude C# SDK, and it has an implicit conversion from the `Effort` enum. As a result, a value such as `Effort.High` is assigned straight to the `Effort` property of `OutputConfig`, with no wrapper object to construct and no cast to write.

```csharp
OutputConfig = new OutputConfig { Effort = Effort.High },
```